An engineer maintains a recipe-planning app pinned to Claude Opus 5 on the Claude API. Weekly meal plans take a while to finish writing, and she wants quicker output without moving to another model version. She wonders whether adding a request parameter is all it takes.

The feature she wants is fast mode, which runs the same model at up to 2.5x higher output tokens per second for a premium price. For Claude Opus 5 it is in research preview, so there is a step before any code: she has to contact her account manager to get access. Once she has it, her Messages API requests set `speed: "fast"` and carry the `fast-mode-2026-02-01` beta header. Fast mode on Claude Opus 5 costs $10 USD per million input tokens and $50 USD per million output tokens.